Every morning Tom, an open-source maintainer, exports `GITHUB_TOKEN` in his terminal for his release scripts and then starts Claude Code in that same terminal. He wonders whether the restricted shell commands Claude runs can see the token.

They can. Bash sandboxing in Claude Code uses the operating system to limit where shell commands write files and which hosts they reach, but by default a sandboxed command sees Claude Code's environment. That includes secrets such as `GITHUB_TOKEN` if Tom exported them.

The list of credentials that the sandbox hides by default covers file locations such as `~/.aws`, and environment variables aren't covered by it. If Tom wants the token kept from sandboxed commands, he has to add his own sandbox entry protecting that environment variable; the default configuration leaves it visible.